"Tool runner" names the beta component of Anthropic's SDKs that replaces a hand-coded agentic loop, the repeated cycle of Claude calling tools and receiving their results. It runs the requested tools, handles requests and responses, keeps conversation state, wraps errors, and provides type safety and validation. Three needs call for the manual loop in its place: human-in-the-loop approval, custom logging, and conditional execution of tool calls.